The owner of a coffee roastery sells at two cafés, ships bags online and bills monthly subscribers, and he isn't sure which of his systems answers which money question. The growth-pulse skill in Anthropic's Small Business plugin assigns each revenue source a best use:

- QuickBooks is best for realized revenue, the number that ties to the books.
- Stripe and PayPal are best for settlement timing, fees, refunds and subscription revenue.
- Square is best for in-person and per-location revenue.
- Shopify is best for order counts, SKU-level revenue (revenue per individual product code) and repeat purchase rate.

Comparing his two cafés is therefore a Square question, finding out whether online buyers come back is a Shopify question, and checking processing fees or refunds is a Stripe or PayPal question. The skill still uses just one of these as the revenue source for each pulse.